The plugin-settings skill (plugin-dev plugin, anthropics/claude-plugins-official) says that if a Claude Code plugin's settings contain file paths, those paths should be checked for path traversal. Its example reads `data_file` from `FRONTMATTER`, the settings file's YAML frontmatter. When the path contains `..`, the script prints an invalid-path warning to stderr and stops with `exit 2`.

```bash
FILE_PATH=$(echo "$FRONTMATTER" | grep '^data_file:' | sed 's/data_file: *//')

# Check for path traversal
if [[ "$FILE_PATH" == *".."* ]]; then
  echo "⚠️  Invalid path in settings (path traversal)" >&2
  exit 2
fi
```